**Writing a go or no-go gate for plugin versions**

A deployment gate built on Claude Platform's Plugins API has to decide whether a plugin version's content scan lets it through. The gate needs its own time limit, such as 15 minutes, and a scan still `processing` at that point is handled as blocked. A scan that errors, fails or comes back `unknown` is handled as blocked too. The gate should not hold on to an earlier verdict: if it reads the version again and the result differs, the newer one applies. Only two results open the gate, `pass` and `warn`.